Teams that reach Claude through Microsoft Foundry or Google Cloud can get accelerated output too, as can those calling the Claude API. The feature is fast mode, stable on four platforms once the Anthropic managed and Google managed versions of Claude Models on Google Cloud are counted separately. What works still depends on the pairing of model and platform. Claude Opus 5.6, for instance, has fast mode on the two Google Cloud platforms. A developer should verify the pairing first, find out whether the model needs a beta header, and only then set the speed.